**commerce-prompt-caching: building mistakes that break a hit**

Anthropic's commerce-prompt-caching skill, in the commerce-builder plugin, names three errors in how tools and prompts are constructed that break a prompt cache hit. The first is iterating a set or dict into prompt text or a schema without sorting it. The second is deciding `tools[]` membership per request, which happens when a flag is read on every request instead of once at construction. The third is rebuilding the static system text or the tool list inside the turn when it should be built in the constructor.